A founder of a small software startup reads the paragraph on how to talk about competitors in her generated brand guidelines. It sounds plausible, but it carries the lowest rating, and she asks how far to trust it.

The Brand Voice plugin for Claude Cowork, made by Tribe AI, treats Low confidence as a best-effort recommendation for which team review is strongly recommended. Its scoring methodology assigns Low when a guideline section meets at least 2 of five criteria:

- single source only
- primarily inferred from indirect evidence
- significant interpretation required
- unresolved conflicts between sources
- limited specificity

The methodology illustrates Low with competitive positioning derived from a single sales call where a competitor was discussed, with no supporting documentation. For the founder, the rating is a signal to have her team review that paragraph before relying on it.